During a pilot at a county records office, a clerk tries to sign in with his work account so that Claude can find files in SharePoint. Microsoft rejects the sign-in with `AADSTS7000218`, and the help desk technician who takes the ticket wonders whether the clerk's laptop needs attention.

The cause sits in Microsoft Entra. For the Microsoft 365 connector in Claude Desktop (Claude for Government), error `AADSTS7000218` at sign-in means that **Allow public client flows** is set to **No** on the app registration, the application that the agency created in its Microsoft tenant for the connector.

The technician passes the ticket to whoever administers that registration, and that person changes **Allow public client flows** to **Yes**. The same **Yes** value is also one of the requirements for brokered sign-in, which uses the operating system's account picker.